An error that appears mid-stream in a Claude Managed Agents (beta) session doesn't by itself mean the turn is over. The sign that a session has given up is a following idle or terminated event, so a C# client records the error and goes on reading. The error arrives as a `BetaManagedAgentsSessionErrorEvent`, and its type is available for the log line:

```csharp
await foreach (var e in stream.Enumerate())
{
    if (e.Value is BetaManagedAgentsSessionErrorEvent error)
        Console.Error.WriteLine($"Session error: {error.Error.Type.Raw()}"); // keep looping
}
```